**Q: I just inherited a repository I've never seen, and there's a bug that seems to pass through several parts of it. Is Claude Code useful before I'm ready to change anything?**

Yes. Reading and understanding a codebase is one of the things Claude Code, Anthropic's agentic coding tool, does in its own right. You can ask it to explain how a feature works, or have it trace a bug throughout your code. Because it has direct access to your files, you don't need to find and paste the relevant snippets first. Two requests that suit your situation:

```
Explain how the checkout feature works in this project.
```

```
Trace why the order total comes out wrong when a discount is applied.
```